Claude Science interactive viewers, which let a user explore scientific results beside a chat in Claude, are used on a computer. On a phone or tablet, the same result appears as a picture of the result or as its text instead. To explore it interactively, the user opens that chat on a computer and selects the result in Claude's answer.